`MerchantAgent` and `ShoppingAgent`, the two reference agents in Anthropic's anthropics/commerce-agents repository, differ in their use of delegates, which are second model calls in the shape of a `DelegateExtension`. `MerchantAgent` accepts `extra_delegates` and comes with a built-in delegate instance named `run_analysis`, which the commerce-merchant-operations skill covers. `ShoppingAgent` registers no delegates.